A homework-help site for astronomy students estimates consumption by counting characters in each prompt and reply. Since the developer let Claude look things up on the web, he no longer trusts that home-made count.

The Claude API reports the numbers itself. A prompt that uses tools, meaning functions that Claude can call, gets a response like any other request: its `usage` metrics include both input and output token counts. With the Python SDK and Claude Opus 5.6:

```python
client = anthropic.Anthropic()
response = client.messages.create(
    model="claude-opus-5-6",
    max_tokens=4096,
    tools=[{"type": "web_search_20260209", "name": "web_search"}],
    messages=[{"role": "user", "content": "What is the latest on the Mars rover?"}],
)
print(response.usage)
```

He can log `usage` for each response and drop the character counting. Web search is a server tool, run by Anthropic, and its per-search charge comes on top of the token cost.